Owen, a team lead, wants a tally of every tool Claude Code uses during a migration. His logger records only a handful of entries, though Claude clearly did far more work.

He attached it to the wrong hook event. `PermissionRequest` hooks run only when Claude Code is about to ask for permission, or when it would otherwise auto-deny a call that can't prompt. Calls that need no permission never reach them. `PreToolUse` hooks run before every tool call, whether or not it needs permission, so that is the event for a full tally. Both events match on tool name with the same values, so his matcher carries over.

`PermissionRequest` remains the right choice for counting how often approval was needed. Neither event fires for `EndConversation` calls, so those won't appear in either log.